Holding a Claude API credential is not the whole setup for automating support routing. Testing calls for a sample of past support tickets. The ticketing system already in use must be both reachable and familiar to the developer, and the Anthropic SDK has to be installed. Together with the credential, these make up the prerequisites for ticket routing with Claude.